**Letting an agent respond while its tool calls are running**

In Claude Managed Agents (beta), an agent's ability to continue working and answer messages during its tool calls is off unless it is turned on at session creation. Only select models offer it. Requesting `enabled` with any other model produces an error, and the session is not created. The setting that controls this behavior is the `async_tools` parameter in the body of `POST /v1/sessions`.